Before quoting a pricing memo in a proposal, a sales analyst wants to see who wrote it, when it last changed and which app it lives in. He also needs whatever identifier will fetch the whole memo.

In Glean's Client REST API, as used by the enterprise-search skill in Anthropic's anthropics/claude-tag-plugins repository, every search result includes a `document` field holding a Document object. Its `id` is the index-wide document ID, the value that `POST /rest/api/v1/getdocuments` takes. `datasource` is the source app name, and `docType` is a type specific to that datasource. `title` and `url` are there too. The `metadata` object includes `datasource`, `documentId`, `createTime`, `updateTime` and `author`, which covers the writer and the dates.

He can list these for each hit in a search response:

```bash
jq '.results[].document | {id, datasource, docType, title, url, metadata}'
```